# First-hour checklist: Agent Skills in the Claude API from a Linux laptop

Agent Skills extend Claude with specialized expertise, such as building presentations. This checklist takes a Python developer on Linux as far as printing the available Skills.

**1. Confirm the prerequisites.** You should have basic familiarity with making API requests, plus a Claude client SDK for your language. `curl` together with `jq` works in place of an SDK.

**2. Get an account.** Sign up for a Claude Console account at platform.claude.com, or sign in to an existing one.

**3. Install `ant`, the Claude Platform CLI.**

```bash
curl -fsSL https://platform.claude.com/install/ant.sh | sh
```

This script also serves macOS and Windows Subsystem for Linux (WSL). A colleague on Windows can run it inside WSL, and if they sign in there, their code must run in WSL too so that it finds the sign-in.

**4. Sign in.** CLI sign-in is the recommended authentication for local development.

```bash
ant auth login
```

A browser window opens. On the first sign-in you choose an organization, if you belong to more than one, and then a workspace. The SDK uses these credentials automatically unless `ANTHROPIC_API_KEY` is set.

**5. Print the Skills.** With imports and `client` setup at the top of your Python script, add:

```python
skills = client.skills.list(source="anthropic")

for skill in skills.data:
    print(f"{skill.id}: {skill.display_name}")
```

The Skills sit in the `.data` attribute of the result, and each entry carries an `id` and a `display_name`.